**How the Binder Gauntlet screen separated PD-L1 binders from non-binders**

Binder Gauntlet, a skill in Anthropic's life-sciences GitHub repository for designing de novo miniprotein binders, scores candidates with three structure predictors: ESMFold2 in its fast configuration, ESMFold2 in its full configuration with the target's alignment, and Protenix with the alignment. Interface confidence is measured as ipSAE, and the headline score, "all three", is the mean of the three programs. The file `binder-gauntlet/backtests.md` reports how public proteins fared against PD-L1.

The negatives stayed low. All thirteen (eleven presumed non-binders and two negative anchors) scored below 0.25 on the mean, and none reached 0.5 on any seed of any program. Top7 was highest at 0.24, followed by an anti-EGFR adnectin (0.22), an anti-HER2 DARPin (0.16) and brolucizumab (0.15). These proteins are presumed not to bind; they were not assayed. The two antibody-format negatives scored 0.01 and 0.15, so antibody format alone did not create false positives. Protenix by itself was noisiest on negatives (best seeds 0.44, 0.42 and 0.33), and the clean separation is credited to the mean.

The nine known binders split by format, with each antibody counted once although its variable region (Fv) was tested in two chain orientations. Five scored with the binder anchors: natural PD-1 (0.83), engineered PD-1 (0.84), avelumab's Fv (0.83, 0.82), the de novo binder DBL2_02 (0.81) and BMS-936559's Fv (0.64, 0.68). DBL1_03 was marginal at 0.34, only 0.10 above the top negative; full ESMFold2 placed it on all five seeds (0.57–0.66) and neither other program did. Six of nine therefore cleared every negative.

Three scored like non-binders: KN035 (0.10), atezolizumab's Fv (0.05, 0.07) and durvalumab's Fv (0.08, 0.01). Atezolizumab and durvalumab are marketed anti-PD-L1 antibodies, and KN035 is the binding domain of envafolimab, approved in China.